# Faithful relaying: what a Claude Code gateway must not alter

An LLM gateway stands between Claude Code and a model provider, and much of its compatibility comes from passing certain things along exactly as it found them. The principle applies in both directions.

On the request side, consider a gateway in front of Claude Platform on AWS. That platform, like Microsoft Foundry, uses the Anthropic Messages format, even though Claude Code has separate variables for them (`ANTHROPIC_AWS_BASE_URL` and `ANTHROPIC_FOUNDRY_BASE_URL`). A gateway fronting either one implements Anthropic Messages. For Claude Platform on AWS it must additionally forward `anthropic-workspace-id`, a header that platform needs on each request.

On the response side, completeness and order matter. Claude Code expects every event of a streaming response, in sequence, ending with the final `message_delta` and `message_stop`. Suppose a content block has started and the gateway then closes the body normally without relaying that final `message_delta`. Claude Code handles the result as a dropped connection.

Odd-looking events deserve the same care. When an Amazon Bedrock guardrail blocks a reply, later events may refer to a content block that was already closed by `content_block_stop`. A gateway that filters these out as errors removes something Claude Code relies on, so they should pass through unmodified.

Encoding is part of the contract as well. On the Amazon Bedrock InvokeModel format, the reply to `/model/{model}/invoke-with-response-stream` is binary, labeled `application/vnd.amazon.eventstream`. Claude Code can parse it only in that form, and fails if the gateway re-encodes it as server-sent events or replaces the `Content-Type` value.